**Q: Which hook events should I learn first in Claude Code? I just need the names to look up.**

Start with these four hook events, which the Claude Code team at Anthropic highlights among its power user tips:

- `PostToolUse`
- `Stop`
- `PostCompact`
- `PermissionRequest`

Hooks in Claude Code attach to lifecycle events, and these are the names to search for in the hooks reference at code.claude.com/docs/en/hooks. Custom hooks can also be bundled in a plugin together with skills, agents and MCPs. Claude Code ships frequently, so check version-specific details against code.claude.com/docs before you pass hook guidance around your team.